A solar installer's developer wants Claude to call a quoting MCP server, first from her laptop and later from a cloud VM, and wonders whether one recipe covers both machines. MCP tunnels on Claude Platform (research preview, access by request) offer two Docker Compose install paths.

With programmatic access, the recommended option, a `setup` service authenticates through Workload Identity Federation and leaves the tunnel domain, tunnel token and certificates in `data/`. It also registers the certificate authority (CA) with Anthropic. The host needs an OIDC identity provider, such as a cloud VM metadata server or SPIFFE.

The manual path has no `setup` service. She fetches the token from the Claude Console, generates the certificates and registers the CA herself. That path suits local development and testing, so it fits the laptop, and it is also the one to use when **Set up programmatic access** wasn't turned on.